Which API version does a request from the `ant` command-line tool declare, and how does it authenticate to the Claude API? The HTTP trace for listing beta agents shows both answers.

```bash
ant --debug beta:agents list
```

In the documented output of this command, the version is `2026-10-21`, sent in the header `Anthropic-Version`. The credential is of the Bearer type and travels in the header named `Authorization`, where the trace displays `<REDACTED>` in place of the key.